Who has to ask Anthropic for approval before attaching a customer-managed encryption key (CMEK)? An organization without Enterprise Frontier Safeguards or Enterprise Data Controls does, and it asks by contacting its Anthropic account representative. Customers with either offering already have the approval as part of it. In both situations, being approved does not start anything on its own. The feature that the approval concerns, the audit record of Anthropic employees viewing covered content, is Access Transparency, and approval alone leaves it off.